# Code Review: Agent and Session Request Bodies for Managed Agents

These comments cover a pull request that calls Claude Managed Agents over raw HTTP with the beta header `managed-agents-2026-04-01`. It creates an agent with a linter tool and then starts a session on a GitHub branch.

**Comment 1: give the agent its role.** The `POST /v1/agents` body has no instructions. Add them as a top-level `system` string, level with `name`, `model` and `tools`:

```json
"name": "Code Reviewer",
"model": "claude-opus-5-6",
"system": "You are a senior code reviewer. Be thorough and constructive."
```

**Comment 2: the linter's policy is wrapped in `default_config`.** That wrapper is how the built-in toolset, `agent_toolset_20260401`, sets its policy, along with `configs` entries such as `{"name": "web_fetch", "enabled": false}` for individual tools. A custom tool can share the `tools` array with that toolset, but its `permission_policy` goes on the tool definition itself:

```json
{
  "type": "custom",
  "name": "run_linter",
  "description": "Run the project linter on a file",
  "input_schema": {
    "type": "object",
    "properties": {
      "file_path": { "type": "string", "description": "Path to lint" }
    },
    "required": ["file_path"]
  },
  "permission_policy": { "type": "auto" }
}
```

The rest of your definition is right: `"type": "custom"`, a name, a description and a JSON Schema under `input_schema`.

**Comment 3: move the repository to the session.** The draft puts it in the agent body. Repositories are mounted through the `resources` array of `POST /v1/sessions`.

**Comment 4: `checkout` is an object.** The draft passes the branch as a bare string. The entry should read:

```json
{
  "type": "github_repository",
  "url": "https://github.com/owner/repo",
  "mount_path": "/workspace/repo",
  "authorization_token": "ghp_...",
  "checkout": { "type": "branch", "name": "feature-branch" }
}
```

With this entry, the repository appears at `/workspace/repo`, the GitHub token travels in `authorization_token`, and `feature-branch` is the selected branch.